**Our team routes Claude Code through a gateway. I asked for the one-hour prompt cache and it doesn't seem to stick. What should we check?**

That depends on which kind of gateway you use.

For an LLM gateway that you set with `ANTHROPIC_BASE_URL`, look at header handling. Part of the request for the one-hour time to live (TTL) travels in the `anthropic-beta` header, so the gateway has to be configured to forward that header unchanged.

For the Claude apps gateway, the request goes through your administrator: ask them to request the one-hour TTL in a gateway policy.

Afterward, run `claude -p "hello" --output-format json` and read `usage.cache_creation`. One-hour writes for the main conversation show up under `ephemeral_1h_input_tokens`.